**`statuses[]` on List Sessions**

`statuses[]` is the optional query parameter that filters by session status on the Claude API's List Sessions endpoint (`GET /v1/sessions`, Managed Agents beta). It accepts four values: `rescheduling`, `running`, `idle` and `terminated`. Repeating the parameter matches sessions in any of the listed statuses, so the request below returns sessions that are either running or idle.

```
GET /v1/sessions?statuses[]=running&statuses[]=idle
```